Suppose a credential was baked into a sandbox image or saved in an environment file, and you now fear someone has seen it. If it is the credential that lets a self-hosted Claude Managed Agents worker (beta) poll its environment's work queue and return results to sessions, rotate it without delay and keep the replacement in a secrets manager. That credential is the environment service key, named `ANTHROPIC_ENVIRONMENT_KEY`. It does not apply on cloud platforms, where workers present the platform's own credentials.